**Claude Opus 5 in Claude Code 2.1.219**

Claude Opus 5, with the model ID `claude-opus-5`, was added to Claude Code, Anthropic's agentic coding tool, in version 2.1.219 and became the default Opus model in that release. The changelog lists it with 1M context and fast mode at $10/$50 per Mtok (million tokens). Version 2.1.219 also took Opus 4.7 out of fast mode, which left the `/fast` command applying to Opus 5 and Opus 4.8. The claude-api skill was updated to default to Claude Opus 5 and gained a migration path from Opus 4.8.